Starting over with a brand-new thread is the remedy when the Claude Messages API loses a conversation it was holding. Gather the complete history, append the messages you were trying to send, restore `system` and `tools`, and mark the request like this:

```json
"thread": {"type": "create"}
```

Later turns then point at the `id` of this new response. Code that uses the SDK thread helper gets the procedure automatically. It is called a replay in the message threads beta, and its trigger is a continue request failing with a 404 error coded `thread_not_found`.